Owen copied a line into his GitHub Actions workflow, saw the job pass and marked the security ticket done:

```yaml
environment: mcp-registry-publish
```

His MCP Registry token (the registry is in preview) is still a plain repository secret, so nothing has been secured. The `environment:` key is what allows a job to read an environment secret, but by itself it protects nothing. When the named environment doesn't exist yet, GitHub creates it automatically on the first run with no protection rules. A job declaring `environment:` also keeps receiving ordinary repository and organization secrets, which is why Owen's run succeeded.

To get real protection he must store `MCP_GITHUB_TOKEN` as a secret on the `mcp-registry-publish` environment, not on the repository, and configure that environment: a deployment branch rule for the default branch and/or release tags and, for the strongest control, a required reviewer.